**GDPR in the Operations plugin's compliance skill: what's listed?**

Four key requirements appear for GDPR: consent, data rights, breach notification and a DPO (data protection officer). The compliance-tracking skill, which Anthropic includes in the Operations plugin in its anthropics/knowledge-work-plugins repository, gives the framework's focus as data privacy in the EU. GDPR is one of two frameworks in the skill's table that carry a region; the other is HIPAA, marked as US. "GDPR" is also among the trigger phrases written into the skill's description.